**Q: On our Linux self-hosted runner for Claude Code, a `SessionEnd` hook launches a background program. The hook runs long, and lately the background program dies along with it. Is that a bug?**

It matches a deliberate change. For the self-hosted runner, Claude Code 2.1.333 (November 30, 2026) changed what happens when a `SessionEnd` hook passes its time limit: on some Linux hosts, the background programs that the hook started are ended as well.

You have two ways to handle it. One is to make the `SessionEnd` hook finish within its time limit. The other is to move the work to the post-session hook. Because the change applies to some Linux hosts rather than all, two runners may behave differently with the same hook.